**Which endpoint type serves models newer than Claude Sonnet 4.6?**

Upgrading from Claude Sonnet 4.6 to a newer model such as Claude Opus 5.5 on Claude Models on Google Cloud (Google managed) may also require changing the client's region value. A single-region value like `"europe-west1"` selects a regional endpoint, and that type stops at Claude Sonnet 4.6 and the models before it. The newer model needs `"global"`, which selects the global endpoint, or `"us"` or `"eu"`, which select a multi-region endpoint.